**CPT Category II Codes in the procedure-coding Skill**

Anthropic's anthropics/healthcare GitHub repository includes a skill named procedure-coding, which directs Claude to turn one encounter's clinical documentation into the procedure codes a professional coder would submit on the claim. Among those codes are CPT Category II tracking codes, which consist of four digits followed by the letter F and are written ####F.

The skill places Category II codes under the same rule as quality-reporting G-codes, the HCPCS Level II codes in the G8-/G9- range that report participation in a quality program. A Category II code is reported when the encounter is part of a quality-reporting workflow. A data point that merely turns up in routine vitals or history does not justify one.

Claude is therefore told to output a ####F code only when the note shows that the measure was deliberately captured for reporting. The skill names three forms of evidence:

- a quality-measure or health-maintenance section in the note
- attestation language specific to the measure
- a structured screening result

A Category II code that passes this test is looked up the same way as a five-digit CPT code. If a CPT lookup connector is available, Claude describes the service in plain words taken from the note, searches with `cpt_search_codes`, and confirms the result with `cpt_lookup_code`.

That connector may be absent, because CPT descriptors are AMA-licensed and are not bundled with the skill. In that case the instruction is to propose CPT codes from Claude's knowledge of the current code set and to state that they are pending verification against the user's licensed CPT reference.